**Claude before and after the vector search**

A question about science gifts for a daughter passes through claude-2.1 once before the keyword search and once after it. On the way in, Claude rewrites the question as a set of diverse search keywords. Voyage AI embeds those keywords and Pinecone returns matching product descriptions. On the way out, Claude receives the descriptions together with the original question and writes the answer. This two-call design, keyword generation followed by answering, is the one used in the Claude Cookbook's Python tutorial "Retrieval-augmented generation using Pinecone", published February 18, 2024.